A project manager has two small wishes. He'd like to speak an email instead of typing it, with the words landing in the window he is already using. He'd also like a running transcript of his weekly check-in to end up as finished notes.

Minutes Conversation Memory, a Claude marketplace plugin, covers both. Its dictation types straight at the user's cursor and runs on the same local engine as the plugin's on-device transcription; the tool list includes `start_dictation` and `stop_dictation`. Its live sessions are promoted into diarized, summarized meetings when the user stops them, and the tool list includes `start_live_transcript`. Diarized means the transcript is labeled by speaker. When the manager stops the live session after his check-in, it becomes a meeting with speaker labels and a summary.